Lena maintains an open-source library. In one afternoon she reads a tool's list of records, goes through review findings, scrolls a model list and tries to halt a command running in the background. She wants each of these to be easier to scan.

Claude Code 2.1.334 improved all four in the VS Code extension's "new look" interface:

- In tool rows, JSON lists of records show as tables.
- Findings from the `/code-review` command get a row each, with a file link.
- Older models fold under "More models".
- Background work has a Show output link that opens live output and Stop.

So Lena follows a finding's link to its file, expands "More models" when she wants an older model, and clicks Show output to watch the background command or stop it.